Volunteers at a food bank copy pledges from grocery partners' donation websites into a desktop warehouse program. A developer with access to Claude Platform on AWS is writing an agent for the chore, with a settings menu for choosing the model.

The agent can use both of the browser and computer use SDK toolsets (Python or TypeScript SDK) in one request by passing the browser instance and the computer instance in `tools`. Claude Platform on AWS supports the toolsets in beta through the Messages API on 11 models, which are the entries for the menu:

- Claude Opus 5.6, 5.5, 5 and 4.8
- Claude Sonnet 5.6, 5.5 and 5
- Claude Haiku 5.5
- Claude Fable 5.2, 5.1 and 5

No Claude Mythos model belongs in the menu. The list shouldn't be borrowed from Amazon Bedrock, a separate platform with a different set of 10 models.